Two engineers on a mobile team compare screens after planning a feature in Claude Code. Tomás sees a choice at the top of the plan approval menu that begins **Yes, clear context and …**, while Hana's menu offers nothing about clearing context.

The difference is the `showClearContextOnPlanAccept` setting. Tomás has it at `true`. Hana has the default, `false`, under which the menu that appears when Claude finishes a plan in plan mode has no clear-context option.

On Tomás's screen, the rest of the label tells him two things before he chooses: the permission mode the session will continue in, and how much of his context the planning used. Choosing the option approves the plan and clears the conversation context. Hana can get the same option by adding this to any settings file, such as `~/.claude/settings.json`:

```json
{
  "showClearContextOnPlanAccept": true
}
```